Whether members of a Claude Team or Enterprise organization can share plugins with specific colleagues depends on a setting named for a different feature. Anthropic tied plugin sharing with people to it, which means that switching it on enables both kinds of sharing together. That control is the organization's skill sharing setting.